The `DIR/extra_q{k}.md` files of the math-proof `siege` skill are targeted deep-reasoning queries that the judge may write during the draft and refine steps to settle a load-bearing point in the proof. Each takes the next unused number `k` in the run directory `DIR`. A step may add at most 3 of them, and none may be written once `DIR/extra_q10.md` exists. The judge must say in its reply that it wrote them.